**Q: We set `CLAUDE_CODE_ENABLE_FUNCTION_HOOKS=0` back in early access, so mods are disabled across our Claude Code fleet. Anything else to do?**

Yes, because that variable no longer protects current installs. Claude Code v2.1.287 and later ignores `CLAUDE_CODE_ENABLE_FUNCTION_HOOKS` whatever its value, so a `0` leaves mods (plugins that run unsandboxed code inside Claude Code) turned on. Replace it with the `allowManagedModsOnly` option in managed settings:

```json
{
  "pluginConfigs": {
    "cc-plugin-sec-default@builtin": {
      "options": {
        "allowManagedModsOnly": true
      }
    }
  }
}
```

With that option, Claude Code's built-in guard refuses user-installed mods. Mods that count as your organization's still run, and so do the mods built into Claude Code.